Splitting a long `main.rs` into modules, the maintainer of a carpool-matching app creates one file for starting agent runs with a spending limit. He guesses that everything it needs comes from a single path.

Two paths are involved. For Claude Managed Agents (beta), the Anthropic Rust SDK keeps the session types `SessionCreateParams`, `BetaManagedAgentsBudget` and `BetaManagedAgentsSessionAsyncToolsParams` in `anthropic::types::beta::sessions`. The money types `BetaMonetaryAmount` and `BetaCurrency` sit one level up, directly in `anthropic::types::beta`. His new file therefore starts with two `use` statements:

```rust
use anthropic::types::beta::{BetaCurrency, BetaMonetaryAmount};
use anthropic::types::beta::sessions::{
    BetaManagedAgentsBudget, BetaManagedAgentsSessionAsyncToolsParams, SessionCreateParams,
};
```

A capped session draws on both lines. `BetaMonetaryAmount` carries an amount in cents with `BetaCurrency::Usd`, and `BetaManagedAgentsBudget::limit(cap)` wraps it for the session parameters at creation, the only time a budget can be set.